Moving an application over from another provider, setting up Multi-Factor Authentication (MFA), and getting started quickly through quickstarts are the three topics named for one plugin in the Claude plugin marketplace. That plugin is Auth0, which the marketplace presents as a collection of essential Auth0 skills. Its page sits at claude.com/marketplace/plugins/auth0.